After opening her pull request to the Claude Cookbooks, a graduate student named Mei sees a list of automatic checks appear, and she wants to know what they examine.

According to the contributing guide of the anthropics/claude-cookbooks repository, its GitHub Actions workflows do five things automatically. They validate notebook structure, lint code with ruff (a Python linter and formatter with native Jupyter support), test notebook execution, and check links. In the fifth, Claude reviews code and model usage. The execution test is marked as being for maintainers.

Mei can anticipate some of this locally. The repository's Claude Code slash commands `/notebook-review`, `/model-check` and `/link-review` use, the guide says, the exact same validation logic as the CI pipeline, so running them before pushing helps her catch the same issues early.